Meera runs a small wealth management practice and spends much of her week moving between a portfolio system, a client database and planning software. She wonders whether Claude offers anything built for her line of work, rather than a general assistant that knows nothing about her tools.

Anthropic announced that Claude for Financial Advisors is available, and it addresses this case. It is a plugin that bundles two things: advisor skills, which cover tasks such as meeting prep and portfolio rebalance reviews, and new connectors to portfolio platforms, CRMs and planning tools. Because the skills and the connectors come together in one plugin, Meera would get both the advisor workflows and the links to those three kinds of systems from the same package. She can find it in Cowork's plugin browser.